While planning a recipe-recommendation app on the Claude API, an engineer finds a feature page that mentions "ZDR" with no qualifier. She has heard that Anthropic has two kinds of zero data retention and cannot tell which one the page means.

The two kinds are legacy zero data retention (Legacy ZDR) and Enterprise Frontier Safeguards (EFS ZDR). EFS ZDR is in beta and still rolling out. During that rollout, the plain term "ZDR" in Anthropic's documentation refers to Legacy ZDR everywhere outside the Enterprise Frontier Safeguards guide.

Her feature page is not part of that guide, so she should read its statement as one about Legacy ZDR and not take it as a statement about EFS ZDR. To learn whether the beta arrangement covers the same feature, she checks Anthropic's feature eligibility table, which lists the API features that each arrangement covers.